Which Claude Opus versions will cache a 2,500-token prefix? Opus 4.7 will, because its threshold is 2048 tokens. So will Opus 4, Opus 4.1 and Opus 4.8, which need 1024, and Claude Opus 5, Claude Opus 5.5 and Claude Opus 5.6, which need 512 (check the prompt caching docs before relying on that value). Opus 4.5 and Opus 4.6 won't, since both require 4096, more than the older Opus 4 and Opus 4.1 do. This threshold is the minimum cacheable prefix, and a version number alone doesn't predict it.